Two complaints reach the developer of a ski resort's Claude-based assistant. The front-end engineer says replies arrive in changing layouts. Guest services says the lift-pass refund rules differ from chat to chat. The developer hopes one prompt change will fix both.

These are separate problems, each with its own technique. Constraining with examples means putting a sample output in the prompt, and it shows Claude what a reply should look like. Retrieval means supplying a fixed information set, and it gives Claude the material that answers are based on. The layout complaint calls for a sample, and the refund complaint calls for the resort's policy text. One prompt can carry both the policy and a reply format:

```text
<kb>
  <entry>
    <id>1</id>
    <title>Lift-pass refunds</title>
    <content>Unused passes are refunded at the ticket office.</content>
  </entry>
</kb>

When helping users, always check the knowledge base first. Respond in this format:

<response>
  <kb_entry>Knowledge base entry used</kb_entry>
  <answer>Your response</answer>
</response>
```